The `/claude-api` command gets Claude's help with building on Claude Opus 5.6. It can migrate an existing project:

```text
/claude-api migrate this project to claude-opus-5-6
```

It can also report what would break while leaving the code alone:

```text
/claude-api list what breaks moving to claude-opus-5-6. Don’t edit code.
```

Updating a project's prompts for the model and building a small new app are two further jobs that the command handles.